Codename goose, Block's open source AI agent, uses MCP to connect diverse systems. According to Anthropic's Block case study, Block can build an MCP server for any internal tool and connect it to workflows. One result is that Block's operations team uses AI to close case tickets, and departments in general get help accessing the data they need. Claude on the Databricks Data Intelligence Platform is the default model in Block's goose deployment.